The resource handler in the mcp-builder skill's Node/TypeScript guide (anthropics/skills, covering v1 of `@modelcontextprotocol/sdk` for projects already on v1) is the async function passed to `server.registerResource()`. It matches the incoming URI against a regular expression to extract the document name. A URI that does not match causes it to throw `Invalid URI format`. A matching URI leads it to load the document and return a `contents` array whose entry has `uri`, `mimeType` and `text`.

```typescript
async (uri: string) => {
  const match = uri.match(/^file:\/\/documents\/(.+)$/);
  if (!match) {
    throw new Error("Invalid URI format");
  }

  const documentName = match[1];
  const content = await loadDocument(documentName);

  return {
    contents: [{
      uri,
      mimeType: "text/plain",
      text: content
    }]
  };
}
```